An IT technician named Ravi supports a team that uses Macs, Linux laptops and Windows PCs. He must connect a locally built weather tool to Claude on each one, and on some machines he finds no settings file to edit.

Claude for Desktop reads its Model Context Protocol (MCP) server configuration from `claude_desktop_config.json`. MCP servers are programs that provide capabilities such as tools the LLM can call. The file's location depends on the operating system, and these commands open it in VS Code:

```bash
# macOS
code ~/Library/Application\ Support/Claude/claude_desktop_config.json

# Linux
code ~/.config/Claude/claude_desktop_config.json
```

```powershell
# Windows
code $env:AppData\Claude\claude_desktop_config.json
```

Any text editor works. Where the file does not exist, Ravi must create it at that path. He then adds the server under the `mcpServers` key, saves, and restarts Claude for Desktop.